**Where `$/run` and `spend` come from**

The status table posted during eval hill-climbing on a Claude-powered app (`/claude-api hillclimb`: change the app, rerun the eval, report) shows `$/run` and `spend`. Neither number is calculated by the eval runner, which records model names and token usage but does no cost math. Pricing happens later: the full report viewer handles it if that viewer is on disk, and if not, each row is priced from model rates when results are reported, counting cache writes at 1.25 times the input rate. The per-row value behind both figures is `cost_usd`.